**Worked example: from one Zoom pixel to an RGB color**

This example reads the pixel at x = 100, y = 50 from a 1920-pixel-wide frame captured with the Zoom Windows Meeting SDK, following the raw video capture guide in the Zoom plugin for Claude. The frame is in YUV420 (I420) format, where brightness (Y, or luma) is kept at full resolution and the two color planes, U (Cb, blue-difference) and V (Cr, red-difference), are kept at quarter resolution.

First come the buffers. On the `YUVRawDataI420*` frame, `GetYBuffer()` returns brightness, `GetUBuffer()` returns blue-difference and `GetVBuffer()` returns red-difference, while `GetStreamWidth()` supplies the width.

```cpp
int x = 100, y = 50;
unsigned char yValue = yBuffer[y * width + x];
unsigned char uValue = uBuffer[(y/2) * (width/2) + (x/2)];
unsigned char vValue = vBuffer[(y/2) * (width/2) + (x/2)];
```

The Y index is 50 * 1920 + 100 = 96,100. Because U and V are subsampled 2x2, their index is 25 * 960 + 50 = 24,050 in both buffers.

Next, the three values go through the guide's integer conversion:

```cpp
int c = y - 16;
int d = u - 128;
int e = v - 128;

int red   = (298 * c + 409 * e + 128) >> 8;
int green = (298 * c - 100 * d - 208 * e + 128) >> 8;
int blue  = (298 * c + 516 * d + 128) >> 8;
```

Here `y`, `u` and `v` are the pixel's sample values, not coordinates. Suppose they are Y = 235, U = 128 and V = 128. Then `c` is 219, `d` and `e` are 0, and every channel is (298 * 219 + 128) >> 8 = 255. With Y = 255 the same formula gives 278, so the final step matters: each result is clamped to the range 0 to 255.